# Troubleshooting: Matching AI Collaboration Problems to Course Topics

The Claude Academy course "AI Fluency: Framework and foundations" is built on the AI Fluency Framework, a set of four interconnected competencies named Delegation, Description, Discernment, and Diligence. This entry points from a common difficulty to the topic in the course that addresses it.

**Symptom: You are unsure what to hand to AI in the first place.**
Study Delegation. Problem Awareness, Platform Awareness, and Task Delegation are the three elements that learners use to make these decisions strategically.

**Symptom: The AI seems to misread your requests.**
Study Description, the competency for clear communication with AI. It covers Product, Process, and Performance Description, and it comes with foundational prompting techniques.

**Symptom: You accept responses without knowing whether they are good.**
Work on critical evaluation. The course applies it to more than the final text: AI outputs, AI processes, and AI behavior are all evaluated.

**Symptom: The first result is close but not right.**
Use the Description-Discernment loop. As its name shows, it joins two of the four competencies, and the course teaches it as a way to refine results.

**Symptom: You worry that your skills will expire when a new model or tool arrives.**
The framework is not tied to one product. Its competencies are meant to support more effective, efficient, ethical, and safe collaboration between people and AI whichever new models or tools appear.